The simplest cleanup, a moving company's developer thinks, is to have every credential on the warehouse team's connection cancelled and reissued. His crew-dispatch assistant, a first Docker Compose host plus one added host, had used credentials from there by mistake.

The correction procedure for a Claude Enterprise MCP tunnel's domain or ID is narrower. On the wrong tunnel, the tokens to revoke are those that the corrected install and its added hosts used there. He notes which tokens each dispatch host used, then checks whether a warehouse install still uses any of them. Any token still in use by one of that tunnel's installs is kept. An Owner (Owner or Primary Owner) revokes the rest on the wrong tunnel's page, opened from **Organization settings > Tunnels** in claude.ai. With a research preview tunnel, this holds on release 3.0.0 or later.